`browser_toolset_20260801` identifies the browser use tool, which handles tasks inside webpages. Claude Haiku 5.5 supports it, and Claude Haiku 4.5 does not. It is distinct from `computer_toolset_20260801`, the toolset that gives Claude Haiku 5.5 computer use. A project moving from Claude Haiku 4.5 to Claude Haiku 5.5 gains access to browser use as part of that migration.